`owner_type`, `owner_user_id`, `marketplace_id`, and four `created_at` bounds are the filters of `GET /v1/organizations/plugins` in the Claude Enterprise Plugins API. `owner_type` takes `organization` or `user`. `owner_user_id` takes an ID prefixed `user_` and finds that member's plugins, including after the member leaves the organization. The time filters `created_at[gte]`, `created_at[gt]`, `created_at[lte]`, and `created_at[lt]` take RFC 3339 timestamps. Several filters combine with AND. When `marketplace_id` or `owner_user_id` matches nothing in the organization, the response is an empty page, not an error.